# Briefing for a product owner: what "typing" text in an agent UI costs and buys

A session in Claude Managed Agents publishes its activity on an event stream. Left at its defaults, that stream delivers the agent's words as buffered `agent.message` events, and each one appears only once the model request behind it has finished. A user therefore sees nothing of a reply until all of it is ready.

Event deltas are the feature to pick when the reply should appear on screen while the model is still writing it. They add two preview event types to the stream, `event_start` and `event_delta`.

**What you get.** A live preview, delivered on a best-effort basis. Under load, deltas might be shed, so the on-screen text can stop short of the full reply. What did arrive, joined in arrival order for each content block, is always a prefix of the final text. When the buffered `agent.message` lands, the interface drops the preview and shows that event's content, which is the authoritative record.

**What you can skip.** Clients with no need for live text require no preview handling. The buffered events form a complete and correct stream by themselves.

**Maturity.** Event deltas are in beta, under the header `managed-agents-2026-04-01`, on four platforms: the Claude API, Amazon Bedrock, Claude Platform on AWS, and Claude Models on Google Cloud (Anthropic managed). Supported models include `claude-opus-5-6`, `claude-sonnet-5-6`, and `claude-haiku-5-5`.

**Data retention.** The feature is not eligible for Zero Data Retention (ZDR), with one exception: self-hosted Managed Agents under Legacy ZDR. A session is a stateful resource, and its transcript stays until you delete it.